**Q: What is Claude Desktop telling me with "Host needs the OpenSSH client"? I thought the app could do SSH by itself.**

It can, but not for every host. Claude Desktop can connect with its built-in SSH client or with the device's OpenSSH client. This error means the built-in client made the connection, but the host needs the device's OpenSSH client.

The card gives the cause, such as:

- "Claude's built-in SSH can't connect through a jump host (ProxyJump)"
- `<host> needs a jump host, which Claude can't use here`
- `Claude can't check <host>'s key here`

If the card's title names a step, such as asking an admin to change `sshTransport` from `builtin` to `system-openssh`, follow that step.